Claude Opus 4.5 was Anthropic's example, in January 2026, of a more capable orchestrator model increasingly able to evaluate subagent work directly without a separate verification step. An orchestrator is the lead agent that spawns and manages subagents. The article making the point, "Building multi-agent systems: When and how to use them," added that verification subagents, which exist only to test the main agent's work, remain valuable in three cases: with less capable orchestrators, when verification requires specialized tools, and when a team wants to enforce explicit verification checkpoints in its workflow.